SPIRE configuration is the only implementation-specific stage of Anthropic's SPIFFE federation for the Claude API. A different SPIFFE issuer replaces it with its own documented procedures for setting up an OIDC discovery endpoint and retrieving JWT-SVIDs (signed workload identity tokens). The later stages are shared: configuring Anthropic, acquiring and using the token, and scoping the federation rule. They apply to any implementation provided its tokens include the `iss` and `iat` claims, which Anthropic requires and the JWT-SVID spec does not mandate.